**When to omit a response from the conversation**

Some responses shouldn't be added to the history that you send back to the Claude Messages API. With async tools (slow custom calls first answered with `status: "running"`), omit a response from `messages` when two conditions hold. First, it contains a server tool or MCP connector call, a `server_tool_use` or `mcp_tool_use` block, that has no result. Second, it stopped with a value other than `pause_turn` or `tool_use`. The `stop_reason` value `max_tokens` is one example of such a value.